The `oncall-setup` skill in Anthropic's oncall-kit tells Claude to begin each of its five setup phases with the same four-line briefing, before any tool call. The briefing states what happens, how long it takes, what changes, and what the closing gate will ask of the human. Claude is then to run the phase, deliver its output and stop at the gate. The skill's estimates are Discover ~10 min, Mine ~30–60 min of Claude's work plus ~20 min of human review, Interview ~15 min, Validate ~30 min, and Install ~15 min of the human pasting routines.